Picking the pragmatic option is the fallback suggested for someone who remains in doubt among too many architecture choices. Ahead of that fallback are two other suggestions: rely on the recommended approach, which rests on analysis of the codebase, and request further explanation if uncertainty remains. The advice applies to Phase 4 of `/feature-dev` and appears in the README of the Feature Development Plugin (feature-dev) for Claude Code.